**Claude Enterprise. Who enables the Compliance API, where, and what starts?**

By default the primary owner does it, on the API settings page in claude.ai (**API** under **Organization settings**).

That changes if your parent organization is enrolled in Centralized Management. In that case a parent organization owner enables the Compliance API on the API keys page at `admin.claude.com/api-keys` instead.

Two things start when it is enabled. One is activity recording. The other, which applies to Claude Enterprise organizations, is transcript capture for local sessions, meaning sessions that run on users' machines. Enablement takes place at the parent organization level and cascades to every linked organization in both claude.ai and Claude Console.